**How to test whether a preserved-thinking mismatch returns a 400**

The Claude API's preserved-thinking check rejects or reports `thinking` blocks whose earlier conversation was edited. On Claude Fable 5.1, Claude Opus 5.5, Claude Sonnet 5.5 and Claude Haiku 5.5, a failing request with `prefix_mismatch_behavior` unset may or may not get a 400. On Amazon Bedrock and Google Cloud Vertex AI, the 400 applies to accounts and projects whose first use of Claude there was on or after August 31, 2026, while older ones may see either outcome.

Production responses are the first evidence. Look for 400s from the check, or for `thinking_mismatch_allowed` entries. A request carrying only the beta header reports one such entry per failed block when it gets no error.

To probe directly:

1. Take a history produced by the model your code targets.
2. Edit it at a point that has a thinking block after it.
3. Leave `prefix_mismatch_behavior` out and send the beta, which on the Claude API is this header:

```text
anthropic-beta: thinking-binding-controls-2026-08-01
```

4. Send the unedited history the same way as a control.

A 400 on the edited request alone means it got the error. `thinking_mismatch_allowed` entries mean blocks failed and no error was raised. An empty array proves nothing. The Message Batches API returns 200 in both cases, so its status code does not separate them.

The result describes one request and guarantees nothing about the next. For dependable behavior on these four models, go append-only or opt in by setting `prefix_mismatch_behavior`. Otherwise, handle both cases.